**Prototype runs on the Messages API in Claude Platform on AWS, and next quarter we move to Managed Agents there. Will I have to recheck which models keep preserved thinking?**

No new list applies: Claude Platform on AWS offers preserved thinking for the same seven models in both APIs. They are Claude Fable 5.2, Claude Fable 5.1, Claude Opus 5.6, Claude Opus 5.5, Claude Sonnet 5.6, Claude Sonnet 5.5, and Claude Haiku 5.5.

Preserved thinking determines whether a model can use a thinking block from an earlier turn, and it is always on for those seven in the Messages API and in Managed Agents. Claude Mythos 5.2 and Claude Mythos 5.1 aren't listed for either API on this platform.